Cheap tokens lower a Claude app's bill only if the inexpensive model does the job in place of the strong model. Keeping the strong model as lead and giving it a low-cost assistant has no such payoff: on representative benchmark evals, the lead paid about an order of magnitude in its own tokens to take in that assistance, a figure worth re-measuring on the app's eval. The pattern that pays is called substitution, and the helper pattern that never pays is called addition.